**Q: I read that one in ten Claude Code sessions at Gusto hits a block in auto mode. Wasn't that reported as a sign the feature gets in engineers' way?**

No. Anthropic presented the figure the opposite way. Its August 7, 2026 article said that about 10% of Gusto's sessions since mid-May included a classifier denial, meaning that auto mode's classifier, which reviews each tool call in place of a permission prompt, blocked an action. Anthropic called this "evidence it's doing real work without slowing legitimate tasks."

The article also gave Gusto's reason for adopting auto mode: the company wanted to end the permission fatigue that was pushing its engineers toward bypassing permission checks entirely.